**Ruby dev here. Which parameter takes the system prompt on a Managed Agents agent, and what happens to my `CLAUDE.md` content?**

In Ruby the parameter is `system_`, with a trailing underscore. Python calls it `system`, and C# and Go call it `System`. Claude Managed Agents (beta) has no `CLAUDE.md` hierarchy to migrate into. Both the Claude Agent SDK's `system_prompt` option (TypeScript: `systemPrompt`) and whatever lived in your `CLAUDE.md` files map to that single string on the agent. The Python version looks like this, where `tools` is your list of tool entries:

```python
agent = client.beta.agents.create(
    name="weather-agent",
    model="claude-opus-5-6",
    system="You are a concise weather assistant.",
    tools=tools,
)
```

Changing the string later is an update to the agent, which produces a new server-side version.